A nightly job at an accounting startup asks a Managed Agents session to write a summary of expenses. The Rust program marks the job complete as soon as its `while let Some(event) = stream.try_next().await?` loop exits. Some mornings the summary is half written, yet the job shows as done.

In the Rust SDK's beta Managed Agents methods, the session's event stream can end, or `try_next()` can fail, before the agent's turn is over. A closed stream therefore doesn't prove that the work finished.

Decide from the events instead. Stop on `SessionStatusTerminated`, or on `SessionStatusIdle` when `idle.stop_reason.kind()` isn't `"requires_action"`. If the stream ends or fails without either, open it again with `events.stream(&session.id)`, read the history with `events.list(&session.id).auto_pager()`, and skip event IDs already handled. Here `events` is `client.beta().sessions().events()`.